An administrator at a nonprofit saved a fix to the grant-writing plugin in claude.ai. Minutes later the developer's nightly job uploaded a build, and the administrator's fix never went live, even after its check passed.

With content scanning on in a Claude Enterprise organization, a version saved in claude.ai might wait for its scan: it is stored while the served version stays unchanged, and it is normally served once `content_scan` reads `completed` with `pass` or `warn`. An upload through the Plugins API to an unpinned organization-owned plugin is normally served at once. When that upload becomes the served version, it cancels any wait, and the version that was waiting is served only if someone chooses it.

To serve the fix, the developer sets `served_version_id` to it with `POST /v1/organizations/plugins/{plugin_id}`, which also pins the plugin permanently.